While reviewing a teammate's script that looks up Zoom recordings by meeting, Fatima spots that some of the meeting identifiers contain slashes, and the script drops them straight into the web address. She asks whether they need special treatment.

They do. The Zoom plugin's Recording & Transcription guide, part of the partner-built Claude plugin in Anthropic's knowledge-work-plugins repository, notes that a meeting UUID must be double-encoded in the recordings API path if it contains `/` or `//`. Its example applies `encodeURIComponent` twice before building the URL:

```javascript
// Double-encode UUID if it contains '/' or '//'
const encodedUuid = encodeURIComponent(encodeURIComponent(meetingUuid));

const response = await axios.get(
  `https://api.zoom.us/v2/meetings/${encodedUuid}/recordings`,
  {
    headers: { 'Authorization': `Bearer ${accessToken}` }
  }
);
```

Fatima asks her teammate to wrap the UUID in `encodeURIComponent(encodeURIComponent(meetingUuid))` and to put `encodedUuid`, rather than the raw value, into the path.